A game studio wants an agent that works through bug reports in a hosted sandbox over a long, stateful session, without the studio running that infrastructure. Its teams are spread over AWS, Google Cloud and Azure, and the lead asks which of those accounts can host the project.

Claude Managed Agents is the feature: it runs stateful agent sessions in managed cloud sandboxes, and its Agents, Sessions and Environments APIs are in beta. It is available through four routes:

- the first-party Claude API
- Amazon Bedrock
- Claude Platform on AWS
- Claude Models on Google Cloud (Anthropic managed)

So the AWS teams have two cloud choices, and the Google Cloud teams need the Anthropic managed offering. Microsoft Foundry and Claude Models on Google Cloud (Google managed) are not on that list.